**Q: Where's prompt caching in the Claude Vertex AI course? I don't see a module with that name.**

Prompt caching has no module of its own. In the Claude Academy course "Claude with Google Cloud's Vertex AI", it is part of the "Features of Claude" module, where three lessons deal with it: "Prompt caching", "Rules of prompt caching" and "Prompt caching in action". Those follow the module's first three lessons, which are "Extended thinking", "Image support" and "Citations". Features of Claude sits between the Retrieval Augmented Generation module and the Model Context Protocol module, and it concludes with a quiz on features of Claude.